The Meeting Memory by Grain plugin, listed in the Claude marketplace, includes six components that work from Grain meetings. Under the heading "What's included", its listing names them in this order: follow-up, heads-up, prep-me, what-did-we-say, what-do-i-owe and where-things-stand. Each comes with a short description of what it does and when it should be used.